A paid media buyer for an insurance broker suspects that a competitor has been advertising heavily. He wants to look at its ad spending and ad networks, and he is also curious whether traffic data is offered by segment.

The Similarweb plugin for Claude lists tools for both, according to its page in the Claude marketplace. Two are advertising tools:

```
get-websites-ppc-spend
get-website-analysis-ad-networks-agg
```

Two more are segment tools:

```
get-segments-traffic-and-engagement
get-segments-traffic-sources
```

By name, get-websites-ppc-spend addresses spending and get-website-analysis-ad-networks-agg addresses ad networks, which are his first two questions. The segment pair carries the same endings as two of the plugin's website tools, get-websites-traffic-and-engagement and get-websites-traffic-sources. Analyzing competitor traffic is among the uses that the listing says can be done through simple prompts.